**In our Claude setup a main agent hands work to helper agents. I was going to benchmark only the main agent's model for speed. Am I missing something?**

You're leaving out an axis. When a task runs subagents (your helper agents), a latency search treats their model and their effort level as a separate axis. It is searched the same way as the main model's: current-generation models that the account can call, crossed with the effort levels each one accepts.

Watch the cost side as well. The cost limit per task applies to the whole configuration, so what you compare against the limit is the cost of the main agent and the subagents together for that task.